`com.anthropic.models.beta.sessions.BetaManagedAgentsFileResourceParams` serves two beta requests in the Anthropic Java SDK. When a Managed Agents session is being created, an instance goes straight into `.addResource(...)` on `SessionCreateParams.builder()`. For a session that is already open, the instance is wrapped by `ResourceAddParams` and sent through `client.beta().sessions().resources().add(...)`.

```java
var fileResource = BetaManagedAgentsFileResourceParams.builder()
    .fileId(file.id()) // ID of an uploaded file
    .build();

var addParams = ResourceAddParams.builder()
    .betaManagedAgentsFileResourceParams(fileResource)
    .build();
```